Identifying whose machine-side Cowork or Claude Code session you are looking at, which workspace and organization it belongs to, and when it was created or updated takes only the session's metadata. Anthropic's Compliance API provides it from the list and retrieve endpoints for local sessions: the owner's `user.id` and email address, the organization, the workspace, `product_surface`, `created_at`, and `updated_at`. One field you will not find on a local session is `status`.